Before building a dev container for Claude Code, it helps to see a complete setup in which the CLI, persistent volumes, an egress firewall, and a Zsh-based shell already work together. Such an example exists on GitHub: open the `anthropics/claude-code` repository and look in `.devcontainer`. Since this reference container is offered as a working example and is not maintained as a base image, study how it combines the components and then apply what you need to a configuration of your own.